The private-equity plugin in Anthropic's Claude for Financial Services extends to portfolio operations with three skills. portfolio-monitoring, triggered by `/portfolio`, tracks portfolio company KPIs and variances. value-creation-plan, triggered by `/value-creation`, produces post-close 100-day plans and EBITDA bridges. ai-readiness, triggered by `/ai-readiness`, assesses a portfolio company's AI readiness. The plugin as a whole spans sourcing through portfolio operations.